`CLAUDE_CODE_DISABLE_EXPERIMENTAL_BETAS=1` is an environment variable that can turn off the server-side checks Claude Code's auto mode uses to review actions before they run. That effect changes on February 16, 2027. From that date, when Claude Code uses the Anthropic API, either directly or through `ANTHROPIC_BASE_URL`, the server's checks stay on even with the variable set to `1`.